Service accounts, issuers, and rules for Workload Identity Federation (WIF) share the `/v1/organizations` path prefix with the rest of the Claude Admin API, but they authenticate differently. An Admin API key, the credential shown in that API's `x-api-key` examples, is not a valid way to call them. A request to create, list, or change one of these WIF resources has to include two things: the API version header and an OAuth access token. With curl, the token travels in the `authorization: Bearer` header, and the scope it needs is `org:admin`.